Harvey is a legal AI company that builds Claude's reasoning into its own domain-specific AI platform. Its customers are law firms and Fortune 500 enterprises, which use the platform for contract analysis, due diligence and litigation. Anthropic's customer case study on Harvey lists the company under the legal industry, gives its size as small and its location as North America, and names the Claude Platform as the Anthropic product it uses.